**Q: I forgot to tag Claude in my Slack message, so I edited it and added @Claude. Still no answer after a good while. Did I do something wrong?**

The edit is the reason. Claude Tag doesn't respond when a mention is added by editing an existing message. Delete the message and send a new one that includes `@Claude` from the start. When you @-mention Claude in a new channel message, it reacts with an emoji within a few seconds to show that it picked the message up. It then answers in a thread under your message, or starts a working session there for a request that needs investigation or tools.